Four labels tell an engineer where an incident stands in some oncall-kit channels: `active`, `stale`, `mitigated` and `resolved`. The first two count as open. The last two count as closed, with `mitigated` standing for "fix in, still watching" and `resolved` for "done". Closing and reopening are reserved for humans and are not done by the Claude on-call agent. These states apply only where the channel runs the lifecycle sweep, the kit's scheduled check of open incidents for abandonment.